**Design note: dividing security duties for a self-hosted agent sandbox**

Choosing `config.type: "self_hosted"` in Claude Managed Agents moves tool execution (bash, file operations, code) into a container that the operator runs. Security duties move with it. This note records who does what.

The operator is responsible for:

- hardening the container, for example by running non-root, using a read-only root filesystem and dropping capabilities;
- restricting the sandbox's outbound network traffic, for which no default limit exists;
- keeping and rotating `ANTHROPIC_ENVIRONMENT_KEY`, the credential for the environment's work queue;
- running the tool process with the least privilege it needs;
- setting log retention and redacting logs.

Four things are beyond Anthropic's reach, and the design must not assume them. Anthropic cannot check the operator's image or its supply chain. It cannot sandbox tool execution inside the operator's container. It cannot enforce retention after tool output has arrived on the operator's systems. It also cannot fast-revoke an environment key that has leaked, which is why the key lives in a secrets manager and gets rotated upon exposure.

Separation between parties follows a simple unit. Where agents run untrusted code, each trust boundary gets its own workspace and its own environment. An environment key reaches one environment's work queue, so this layout also gives each boundary a separate key.

One exception affects the network plan. The `web_search` and `web_fetch` tools run on Anthropic's servers, so the sandbox firewall does not govern them. They are controlled through the agent toolset (`enabled`, `allowed_domains`, `blocked_domains`) and through the organization's web settings, found on the Capabilities page of the Console.